What should a beekeeping forum's "ask the assistant" box display when neither of its two models is willing to answer? Hana's first version assumed that somebody down the line always would, so she never designed that screen.

With a client-side retry on the Claude API, the last refusal stands. Her loop sends the same request to `claude-haiku-5-5` and then to `claude-sonnet-5-5`. Another model can usually answer a declined request, but when all of them decline, the loop runs out and the final response still has `stop_reason` set to `refusal`. The app then shows a message of its own.

In Python SDK code, Hana adds one test after the loop, where `response` is the last result of `client.messages.create`:

```python
if response.stop_reason == "refusal":
    print("The assistant can't answer this one. Try posting it to the forum.")
```